**When every request fails because the model is not found**

Ravi, a site reliability engineer, started a Claude Code session in an environment where his primary model could not be found. He had configured a backup model, yet on his older version each request failed, so he quit and relaunched with another model by hand.

Claude Code 2.1.152 (May 27, 2026) changed how the `--fallback-model` setting handled this case. When the primary model was not found, Claude Code switched to the configured `--fallback-model` for the rest of the session instead of failing every request.

Two details matter for Ravi. A fallback model has to be configured for the switch to happen, and the switch lasts for the remainder of that session. He can check his version with `claude --version` and keep passing `--fallback-model` at launch.